Paying more per token does not buy a larger window among four Claude models: each has 1M tokens of context and 128K tokens of max output on the synchronous Messages API. At base prices per million tokens, $8 input and $40 output is Claude Fable 5.2, $4 and $20 is Claude Opus 5.6, and $2 and $10 is Claude Sonnet 5.6. The starting rate of $0.10 and $0.50, valid for prompts up to 100,000 tokens, is Claude Haiku 5.5.